`source.type` is the value to read for an Agent Skill's origin in the current Claude Skills API, because `source` is an object there rather than a string. A custom Skill that you uploaded reports it like this:

```json
{"type": "custom"}
```

The example catalog value is `"anthropic_example"`. Requests that still send the `skills-2025-10-02` beta header get the older form, in which `source` is simply the string `"custom"` or `"anthropic"`.